A Claude API key, a credential from your cloud provider, and a token accepted by your model gateway can all fill the same slot in self-hosted Claude Managed Agents. This option lets model calls go to the Claude API (the default), Amazon Bedrock, Claude Models on Google Cloud (Google managed), Microsoft Foundry, or a gateway of your own. Whichever secret the server uses to authenticate those calls is its inference credential.